# A note to a teammate: schemas on Claude Fable 5.2 under customer-managed keys

Hi Priya,

You asked why the migration advice you found for Claude Fable 5.2 doesn't match what we're doing. Our organization uses customer-managed encryption keys (CMEK), and that changes the recipe.

Structured outputs is the umbrella name for strict tool use (`strict: true` on a tool) and JSON outputs (`output_config.format`). In a CMEK organization Claude Opus 5.5 supports structured outputs, while Claude Fable 5.2 and Claude Mythos 5.2 don't. So for each Messages API request you move from `claude-opus-5-5` to `claude-fable-5-2`, delete `strict: true`, delete `output_config.format`, and add a validation step in our code.

The general advice you read covers getting a tool call without forcing one, because Claude Fable 5.2 answers forced `tool_choice` with a 400 error. For most organizations it has three parts: `tool_choice` at `auto`, an instruction naming the tool, and `strict: true` so the arguments fit the schema, with JSON outputs as the alternative when the goal was only schema-valid JSON. We take the first two parts and skip `strict` and JSON outputs. Checking the tool input against its schema becomes our job.

For the step where `file_ticket` must run, don't edit the `system` prompt. If the platform supports mid-conversation system messages, append a `role: "system"` message after the newest `user` turn, along these lines:

```text
Call file_ticket. This call is required on this turn; start your response with it.
```

Nothing earlier in the conversation changes, so cached prefixes still hit and Claude Fable 5.2's thinking blocks stay valid. The arguments of that call aren't strict either, so send them through the same validator.

Marco